"Where does Anthropic find out our product exists?" asks a new hire working on a meeting-minutes service. The service will let city clubs pay for their own Claude usage, and he can't see how the browser returns to the product after a club approves.

The answer is an OAuth app, which is the product's registration with Anthropic for Linked billing (beta). An admin creates it by opening the OAuth apps page in the Claude Console, at platform.claude.com/customers/oauth-apps, and clicking **Create**.

The form asks for a name and a redirect URI. The redirect URI is the address in the product that receives the browser once a customer approves, and it has to follow the redirect URI rules. The app ties that address to a client ID.